Say a user signed in to your product with Claude earlier, and your back end now wants a fresh ID token without another trip to Claude for that person. In the Sign in with Claude beta, prepare for this ahead of time: enable **Offline access** on your app's **Permissions** tab, and add `offline_access` to the `scope` that you send in Step 1, the authorization request. With both in place, the sign-in gives your app a refresh token, which is what it uses to get the new ID token.